**`starting_at` on the per-user token usage report**

`starting_at` is the required query parameter that opens the date range on `GET /v1/organizations/analytics/user_usage_report`, the legacy Claude API report of per-user token usage for Claude Enterprise organizations. The value is inclusive and must be an RFC 3339 date-time that carries a timezone. Two limits apply. It cannot be earlier than 2026-01-01T00:00:00Z, and on the first page it must fall on a UTC day at most 456 days before the current UTC day.

```
GET /v1/organizations/analytics/user_usage_report?starting_at=2026-03-01T00:00:00Z
```